WinGet installs the Claude Code CLI under the package name `Anthropic.ClaudeCode`:

```powershell
winget install Anthropic.ClaudeCode
```

A WinGet installation of Claude Code does not auto-update, which sets it apart from the native install and its background updates. Run the upgrade command periodically to get the latest features and security fixes:

```powershell
winget upgrade Anthropic.ClaudeCode
```